List Code Artifacts is an endpoint of Anthropic's Compliance API that lists Artifacts owned by organizations under the parent organization. Artifacts are pages or sites from Claude products such as Claude Code, chat or Cowork, or documents made from Anthropic's built-in Artifact types. The endpoint is called with a GET request on this path:

```
GET /v1/compliance/apps/code/artifacts
```